**Q: I use `--transform` and `--format` all the time with the `ant` CLI. Is there something similar for reshaping what comes back when a request fails?**

There is a matching pair of flags for that case. `--transform-error` and `--format-error` behave like `--transform` (which picks out part of the response) and `--format` (which sets the output format), except that they act on error responses from the Claude API. This command narrows an error body to one field:

```bash
ant beta:agents retrieve --agent-id agent_011CZZVDfwpymJkThABEftc3 \
  --transform-error error.message --raw-output
```

When the expression given to `--transform-error` matches nothing in the response, the CLI falls back to printing the entire response body.